**Single-image edit with several product photos available**

A single-image edit, made when the user actually supplied several product photos, is one of the mistakes that the QuickDesign skill names for nano-banana-2 and Seedance 2.0 R2V (reference-to-video) work, and it describes the result as a regression. The skill tells Claude to always check what the user uploaded before drafting the prompt. Its rule of thumb is direct: if the user sent 3 product angles, use 3 product angles.